**Decision guide: which control fits which risk in a self-hosted agent sandbox?**

Claude Managed Agents with a `self_hosted` environment runs tools in your container while Anthropic runs the agent loop. Controls are spread over several places, so begin with the behavior you want to prevent.

*The agent's shell commands should reach only certain hosts.* Restrict egress in your VPC or firewall. A self-hosted sandbox comes with no egress limit, and whatever your network permits is reachable.

*The agent should search or fetch only certain sites.* Firewall rules are the wrong tool, because `web_search` and `web_fetch` execute server-side at Anthropic. Use `allowed_domains` or `blocked_domains` in the agent toolset, or switch the tools off with `enabled`. The organization's web settings on the Console's Capabilities page apply too.

*The agent's edits should never reach a hosted memory store.* Attach the store as `read_only`. That stops uploads from the SDK worker's local copy under `/mnt/memory/`.

*The agent should not change the local copy either.* Here `read_only` falls short, since `bash` can still rewrite those files, and subsequent tool calls in the session would read the rewritten version until the store next changes that memory. Turn `bash` off or mount the path read-only.

*Untrusted code from different parties must stay apart.* Allocate one workspace plus one environment to every trust boundary.

*A tool should be unable to damage its container.* Harden the container and cut the tool process's privileges yourself. Anthropic cannot sandbox what executes inside your container, nor can it vouch for your image or supply chain.